**Q: I just started building on the Claude API. Where do I apply to get put into a usage tier? I can't find a form.**

There's no form to find, because you don't apply. Usage tiers on the Claude API are assigned automatically, and you don't need to take any action to be placed in one.

To see which tier you've been given, open the Claude Console, which shows your tier along with your current rate limits. Asking for more capacity is a separate step from tier assignment: if your limits turn out to be too low, you can request higher ones in the Claude Console once you're using at least 50% of your current limits.